**Four mistaken beliefs about long sessions with a Claude API agent**

**"Context editing shortens the transcript by summarizing it."** It does not summarize. Context editing is for context that goes stale over many turns, such as old tool results and completed thinking. It clears tool results and thinking blocks when configurable thresholds call for it, and the transcript stays lean that way.

**"An agent has to pick one context-management pattern."** Many long-running agents run three together. Context editing prunes stale turns within a session. Compaction, also within a session, summarizes earlier context when the conversation is near the context window limit. Memory, in which Claude reads and writes files in a memory directory, provides persistence across sessions.

**"To give the agent a new operator instruction halfway through, edit the system prompt."** Doing so invalidates the prompt cache. On models that support mid-conversation system messages, append a `{"role": "system", ...}` message to `messages[]` and leave the system prompt alone. This works without a beta header and keeps the cached prefix intact. A supporting model reads the message as an operator-authority instruction, not as text from the user.

**"If the model doesn't support those system messages, a cache miss is unavoidable."** There is a fallback. Suppose an operator wants a coding agent to stop touching a certain directory, and the model does not accept `{"role": "system", ...}` entries in `messages[]`. The harness can place that instruction in a `<system-reminder>` text block in the user turn, without modifying the cached system prompt.